Which key actions on Claude Platform have a way back? Revoking and disabling do, and deleting does not. Once a revoked or disabled key has stopped working, Anthropic loses the ability to decrypt whatever it protects, and that lasts until the customer turns the key back on or gives Anthropic access to it again. A deleted key offers no such reversal. The key in question is the customer-managed key (CMEK), held in AWS KMS, Google Cloud KMS or Azure Key Vault and attached to a workspace.